**Q: I'm rolling out the new unified Claude experience to just a couple of roles first. Yesterday's report shows Chat, Cowork, and Chat and Cowork unified all on the same date. Did something break?**

Nothing broke; that's what a staged rollout looks like on an Enterprise plan. The new unified Claude experience, which combines chat and Cowork in one conversation, counts usage member by member. Usage goes under Chat and Cowork unified if the member has access to the new experience at the moment the usage happens. Members in the roles you enabled therefore show up under Chat and Cowork unified, while members who don't have access yet still show up under Chat or Cowork. With both populations active, all three lines can appear on the same day.